Two engineers at the same company received the same link from Dana, who leads quality testing. One opened her test checklist right away. The other is signed in to Claude with his company Enterprise account and still can't get in.

Dana's checklist is a legacy artifact, one made in a Claude chat, and she shared it with "Share & copy link." She also created it inside a project. On Claude Team and Enterprise plans, a legacy artifact made in a project has two requirements for viewers: they must be signed in to the organization with their Team or Enterprise account, and they must have access to that project. The first engineer meets both conditions, and the second meets only one. Sending him a fresh copy of the link won't help. He needs access to the project where Dana made the checklist.